**The `role` field of `BetaExternalStorageFailedCheck` (Claude API, beta)**

The `role` field names the part of the customer's access grant that a failed External Storage verification check is about. External Storage is a bucket registered with the Claude API from the organization's own cloud account. What the role refers to depends on the cloud provider. On AWS it is one of the IAM roles that the setup created. On Google Cloud it is the grant to one of Anthropic's service accounts. A check that is not about one has the value:

```
null
```